On Claude for Government Web, the web app, a software developer had a project whose instructions said to answer in terse bullet points. After importing it into Claude Desktop, he finds that those instructions are not being applied.

Imported instructions wait for approval. A project that had instructions shows a notice on its page saying they came from an import, and Claude doesn't follow them until you accept them. He opens the project under **Projects** and picks one of two buttons:

- **Review instructions** lets him edit the instructions and save them.
- **Use as is** accepts them unchanged.

His bullet-point rule needs no changes, so he clicks **Use as is**. Claude Desktop versions earlier than 1.25927.0 work differently and follow imported instructions straight away.